**Failing, withholding or approving in Claude Approvals**

A repository may want a pull request to fail outright, to go without Claude's approval, or to receive an approving review from Claude. Claude Approvals expresses these outcomes as `claude: blocks`, `claude: comments` and `claude: approves`, written in a rule's `verdict` map in `.claude/approvals.yml`. The failing form has no `seats` key:

```yaml
verdict: { claude: blocks }
```

An approving review has preconditions. The **Claude Approvals** check must pass first, all applicable rules must say `approves`, and no changed file may be left uncovered. The same `verdict` map also states who has to approve.